**Same OAuth token: fine through the Python SDK, 401 through my hand-built request. What's left to try?**

Try adding the header `anthropic-beta: oauth-2025-04-20`. Anthropic's Python and TypeScript SDKs attach it themselves whenever they use an OAuth or federation token, so a request you assemble by hand lacks something that those SDKs send. With a token from the Anthropic CLI (`ant`), the curl version becomes:

```sh
curl https://api.anthropic.com/v1/messages \
  -H "Authorization: Bearer $(ant auth print-credentials --access-token)" \
  -H "anthropic-beta: oauth-2025-04-20" \
  -H "anthropic-version: 2026-10-21" \
  -H "content-type: application/json" \
  -d '{"model": "claude-opus-5-6", "max_tokens": 1024, "messages": [{"role": "user", "content": "Hello"}]}'
```

Treat the header as a troubleshooting step for a 401 from the Claude API, since the documented curl example calls `/v1/messages` without it. Confirm as well that the token sits in `Authorization: Bearer` and not in `x-api-key:`.